**AWS KMS key is ready. Python call to register it with Claude Platform?**

Use the Admin API's external key create method, set the provider `type` to `"aws"`, and pass the key ARN as `kms_arn`:

```python
client = anthropic.Anthropic()

external_key = client.organization.external_keys.create(
    display_name="<friendly-name>",
    geo="us",
    provider_config={"type": "aws", "kms_arn": "<key-arn>"},
)

print(f"id: {external_key.id}")
```

Substitute a display name for `<friendly-name>` and your key's ARN for `<key-arn>`. The result is an external key for the customer-managed encryption key (CMEK) feature, which you then validate and attach to a workspace. Authenticate with an `org:admin` access token in `ANTHROPIC_AUTH_TOKEN`, with `ANTHROPIC_API_KEY` unset. These steps are for Claude Platform; Claude Platform on AWS has its own CMEK setup steps.